**Q: Quick one: why does `/code-review` in Claude Code show `ultra` when I'm not signed in, and why did my remote session stop suggesting `/loop`?**

Both behaviors date from Claude Code 2.1.172. In that release, `/code-review` began keeping the `ultra` option visible even when you aren't signed in to claude.ai. It shows an explanation that the cloud review requires a claude.ai account, so seeing the option doesn't mean you can run it without one. The same release stopped promoting `/loop` in remote sessions. The reason given is that in remote sessions, pending loops don't keep the container alive.